"Mostly fine, but where are the refrigerated loads?" The operations head of a freight broker has just skimmed the fifty test requests for a Claude-powered quoting assistant. The developer, short on time, is tempted to count that as a yes.

It doesn't count yet. These requests are the inputs of an eval, the graded test that will inform deploy decisions, and the app's owner is asked three things: whether the cases represent what the app really sees, whether obvious cases are missing, and whether any don't matter. Work proceeds only after the owner has looked and said yes.

A "mostly, but..." answer means fixing the "but" and showing the set again, so the developer adds refrigerated shipments and returns it for another look. This sign-off is what makes the owner trust the final score. Skipping it produces an eval that is technically runnable and practically ignored.